To see which files a user attached to a given Claude for M365 turn, open that turn's `agent.query` span in the OpenTelemetry collector. Each attachment has an entry with a `content_category` (`image`, `document` or `other`), a `mime_type` and a `file_id`. The ID matches `file.upload.file_id` on the separate `file.upload` span, although the MIME type may disagree with the browser-reported `file.upload.mime_type` there. Limiting a collector to some content categories does not remove these attributes, provided it receives spans. The entry is the span event `file_upload`.